`try_next()` on an auto pager returns one list item at a time in the Anthropic Rust SDK (beta). You get the pager by adding `auto_pager()` to a list method:

```rust
let mut models = client.models().list(ModelListParams::new()).auto_pager();
while let Some(model) = models.try_next().await? {
    println!("{}", model.id);
}
```

Each `try_next().await?` produces the next model, and the SDK fetches further pages when they are needed. A list method used without `auto_pager()` returns a single page of results.